# Briefing: joining a channel that runs the On-Call Kit

Anthropic's `anthropics/oncall-kit` repository on GitHub is a reference implementation, not maintained, for putting a Claude agent in a team's incident channel. Its file `ONBOARD.md` is a single page written for the engineer who arrives after someone else has done the setup. Everything on that page can be done from the channel, so opening the repository is optional.

**The agent's job.** According to `ONBOARD.md`, @Claude has four duties: watching the alert channels, posting a first-pass diagnosis when an alert fires, keeping the incident log, and writing the Monday handoff. It is read-only, which means it proposes and people act. Markdown playbook and policy files in the repository define its behavior, and each change to them goes through a pull request.

**Seeing what runs.** The channel's scheduled jobs are called routines. To list them, ask `@Claude what routines are set up in this channel?`, or read "Standing work in this channel" in the channel canvas, the shared doc that Slack attaches to the channel. Any channel member can stop one with `@Claude disable the {{routine name}}`.

**First questions to try.** The guide suggests these:

- `@Claude what's the state of things — safe to merge?`
- `@Claude what happened with <service> last week?`
- `@Claude why did you page me last night?`
- `@Claude what can you access from this channel?`

**Further reading.** Three files go deeper. `README.md` covers how the setup was built and why. `ONCALL.md` holds the policy on thresholds, routing and escalation. `lessons.md` collects what the team has learned, with the newest entries first.